**List Skills (`GET /v1/skills`) in the Claude API**

List Skills is the Claude API endpoint that returns skills as a paginated list. It is called with the HTTP method `GET` on the path `/v1/skills`. Each response holds one page of skills in its `data` array, together with a `next_page` token for requesting the following page. Three optional query parameters, `limit`, `page` and `source`, control the page size, the page to fetch and which skills are included.

```
GET /v1/skills
```